# Timeline: One Webhook Delivery in the Vercel Sandbox Quickstart

These steps trace a `session.status_run_started` delivery through the Vercel variant of the self-hosted sandbox demos in `anthropics/claude-quickstarts`.

1. **Arrival.** The request reaches `api/webhook.ts`, a Vercel Function that exports nothing but `POST`. Bodies are limited to 1 MiB, and the signature is verified.
2. **Draining the queue.** The function polls the self-hosted environment's work queue and acks each item it claims. It stops when nothing is left or after 25 items.
3. **Sandbox start.** For a new sandbox, the function calls `Sandbox.create()`, uploads the runner with `writeFiles()`, and runs `npm install`. Those three steps take 15 to 25 seconds before the function responds. At start it also creates `/mnt/session` and `/workspace`, the second being the workdir.
4. **Detached runner.** `runner/runner.mjs` is started detached. It takes the sessions token out of `ANTHROPIC_WORK_SECRET`, constructs its client from that token, and invokes `handleItem()` for the claimed item.
5. **Shutdown.** When the sandbox stops, the working tree disappears. The two directories are ordinary ones and not persistent volumes, because Vercel Sandbox has no volume API.

The function's log for a delivery looks like this:

```sh
vercel logs <project>.vercel.app
# [webhook] event=session.status_run_started session_id=...
# [webhook] acked work=... session=... sandbox=sbx_... (created)
```

A retry of the same delivery is matched by event ID in the function instance's memory, where "handled" and "in flight" are tracked separately. The match is best effort, since Vercel may hand the retry to another instance. Nothing relies on it, because the server claims each work item atomically.

Step 3 can be shortened by about 10 seconds by uploading an esbuild bundle of `runner/runner.mjs`.